**Q: My lesson needs cut-out cards at an exact size and a big classroom poster. How does the `k12-lesson-plan-creation` skill handle items like that?**

The skill (anthropics/k12-teacher-skills) reserves its `lesson.json` pipeline for the lesson's document set: pages a student or teacher reads or writes on. An artifact whose value depends on its form, such as exact card dimensions for cutting or poster-scale type, belongs outside it. On the Word path, it is made as its own file in whatever format produces the best version, for example a print-ready PDF, and Claude's judgment picks the format. On the canvas, it is another artboard.

Any shared content comes from `shared`, the content registry in `lesson.json`, so pages can't drift. The file is named in the lesson's Materials like any other page.